# How to run the Map example MCP App in Claude Desktop

An MCP App is interactive UI, such as a chart or map, that an MCP server draws inside a Claude conversation. Developers build one into their own MCP server with the MCP Apps SDK. Before building, you can see how one looks and behaves by running an example. The MCP Apps repository, `modelcontextprotocol/ext-apps`, publishes example servers that run locally with `npx` and connect to Claude Desktop through its configuration file.

These steps use Map, an interactive 3D globe viewer that uses CesiumJS.

1. Install Claude Desktop and sign in.
2. Go to **Settings > Developer** and click **Edit Config**.
3. Add the Map server to `claude_desktop_config.json`:

```json
{
  "mcpServers": {
    "map": {
      "command": "npx",
      "args": ["-y", "@modelcontextprotocol/server-map", "--stdio"]
    }
  }
}
```

4. Save the file, then restart the desktop app so that it connects the server.

To try another example, change the key and the package name and leave the rest of the entry as it is:

| Example | Key | Package | What it shows |
| - | - | - | - |
| Customer Segmentation | `customer-segmentation` | `@modelcontextprotocol/server-customer-segmentation` | Scatter charts and clustering analysis |
| ShaderToy | `shadertoy` | `@modelcontextprotocol/server-shadertoy` | Real-time GLSL shader compilation and display |
| Sheet Music | `sheet-music` | `@modelcontextprotocol/server-sheet-music` | ABC notation rendering with interactive audio playback |

The repository holds more examples, and each comes with a config snippet that is ready to use.

An entry written like the one above fetches the latest published version on every run. If you plan to keep it after the trial, pin a version, for example `@modelcontextprotocol/server-map@2.0.1`.